**Testing the protected path from Claude Code**

A protected tool should withhold its data from someone who hasn't authenticated to the MCP server. With lazy authentication, where only protected tools demand sign-in, a developer can check this by asking for their orders through Claude Code's `claude -p` with `--allowedTools mcp__authtest__get_my_orders`, assuming a server named `authtest`. No order data comes back. Claude instead gets the tool result `MCP server "authtest" needs you to sign in again (run /mcp to re-authenticate)`. The sign-in itself happens in an interactive session, through the `/mcp` command.